**I've run procurement for years, and weak points usually show up only after something breaks. What kinds of risk does Optilogic score when it's connected to Claude?**

According to its Claude Marketplace listing, Optilogic scores risk across a supply chain network in five areas:

- single-source dependencies, where supply relies on only one source
- concentration of demand, facilities or suppliers
- geographic exposure
- capacity
- transport-time risk

Optilogic states the purpose of the scoring as letting users "know where to focus before a disruption." That speaks to the timing problem you describe, because the scores are meant to direct attention to parts of the network ahead of an event. These capabilities are Optilogic's own description of its product.